`name`, in the YAML frontmatter of an Agent Skill's `SKILL.md`, identifies the Skill and follows four rules. It can be at most 64 characters long. It must contain only lowercase letters, numbers and hyphens. It cannot contain XML tags. It cannot contain either of the reserved words `anthropic` and `claude`. A value such as `processing-pdfs` satisfies all four, while `claude-tools` fails on the reserved-word rule.